Prompt caching on the Claude API addresses a system prompt and tool set re-billed on every call. Start with automatic caching. Add an explicit breakpoint on the static prefix when many independent conversations share it or when prefix layers change at different rates. Choose the 1-hour TTL (cache lifetime) if calls are more than five minutes apart. Keep anything dynamic out of the content above the breakpoint and put it in the newest user turn. An explicit breakpoint on a system block looks like this in the Python SDK:

```python
"system": [
    {"type": "text", "text": SYSTEM_PROMPT, "cache_control": {"type": "ephemeral"}}
],
```